The scope of the Model Context Protocol's Infrastructure Working Group (MCP Infrastructure WG) includes GitHub administration and group setup. GitHub administration means creating and configuring repositories, managing teams and access, and automating common administrative tasks. Group setup means putting in place repositories, permissions, email, meetings and other resources, and it applies to MCP groups that have been approved.